At a climbing gym, a Go assistant answers questions like "compare class times at both locations". Its first version sent each lookup's answer as a separate turn, dropped the function list after round one, and stopped after a hard-coded three rounds.

The tool-calling loop for the Anthropic Go SDK handles those three points differently. Every call to the Claude API includes both `Messages` and `Tools`. All results from one response share a single user message. The loop ends when a response produces no results:

```go
for {
	message, err := client.Messages.New(context.TODO(), anthropic.MessageNewParams{
		Model:     anthropic.ModelClaudeOpus5_6,
		MaxTokens: 1024,
		Messages:  messages,
		Tools:     tools,
	})
	if err != nil {
		panic(err)
	}
	messages = append(messages, message.ToParam())

	toolResults := []anthropic.ContentBlockParamUnion{}
	// run each anthropic.ToolUseBlock and append its result to toolResults

	if len(toolResults) == 0 {
		break
	}
	messages = append(messages, anthropic.NewUserMessage(toolResults...))
}
```

The check on `len(toolResults)` replaces the fixed round count.